"Scale through internal expertise" is the third rollout step in Anthropic's guide "Scaling agentic coding across your organization." According to the guide, pilot users, the developers who adopted the tooling first, evolve into internal consultants as adoption grows. Eventually the organization reaches the point where it can run its own agentic coding workshops, with early adopters leading sessions and creating ongoing educational content inspired by their own learnings.